Claude Mythos support for threshold compaction (beta; older context is summarized once input tokens reach a trigger) varies by cloud platform:

| Platform | Mythos models listed |
| --- | --- |
| Amazon Bedrock | Claude Mythos 5.1, Claude Mythos 5 |
| Amazon Bedrock (bedrock-runtime) | Claude Mythos 5.2, Claude Mythos 5.1 |
| Claude Models on Google Cloud (Anthropic managed) | Claude Mythos 5.2, Claude Mythos 5.1, Claude Mythos 5 |
| Claude Platform on AWS | None |